**Q: A colleague signed up for Claude with her work email and was prompted to join our organization, though I never invited her. What is that, and can it cost us money?**

That's organization discovery, a way of joining on Claude Team and Enterprise plans. When staff whose email is on your organization's domain sign up, they are prompted to join your organization. It can affect what you pay: once all purchased seats are taken, every further person who joins this way can add a paid seat automatically, exactly as with an invite link. If you need to remain inside the seats you bought, add people by email invitation under Organization settings > Members, where each pending invitation uses a purchased seat.